Wedding planners use a seating-chart assistant written in Rust, and its company has just signed with a cloud provider that offers Claude. The developer assumes this means dropping the Anthropic crate and writing raw HTTP calls against the provider.

The Anthropic Rust SDK, which is in beta, already includes a separate client for each cloud platform. Using one takes two steps. First, turn on the Cargo feature (an optional part of the crate) that belongs to the platform. Second, import that platform's module from `anthropic::platforms`. For Microsoft Foundry, the feature and the module are both named `foundry`:

```bash
cargo add anthropic --features foundry
```

```rust
use anthropic::platforms::foundry;
```

The same two steps apply to Amazon Bedrock, Claude Platform on AWS, and Claude Models on Google Cloud, whether Google or Anthropic manages it. Only the feature and module names change.